**The create request as recovery from a schema mismatch**

A create request starts a Claude API message thread (beta) by sending the full conversation with `system`, `tools` and this field:

```json
"thread": {"type": "create"}
```

It is also the way back after output that doesn't match your schema, such as a `schema_enforcement_failed` stop on models later than Claude 5.5. Build it without the bad response, so that it ends with your own last message. The SDK thread helper can retain the bad response. Check the helper's params, and if they end with that `assistant` message, delete it from `messages` before creating the new thread.